Token storage for Claude Platform Linked billing (beta) has one permitted reader: the service that refreshes the tokens. Put four values per customer in a secret store: the OAuth access token, the refresh token, and the expiry time of each. Restrict read access to the refreshing service, because anyone who holds an access token can bill that customer until the token expires.